When a previously working install of a Claude Enterprise MCP tunnel turns out to have a new certificate authority (CA) that setup added, the CA that the install had stored is gone. The evidence comes from an Owner or Primary Owner, who opens the tunnel from **Organization settings > Tunnels** in claude.ai and looks under **Certificates**. The conclusion rests on both halves: earlier success and an added CA. The matching repair is "Switch to a CA that setup added", which on research preview tunnels needs release 3.0.0 or later.